**Who makes the next request? Repetition in the Anthropic Go SDK**

Some follow-up requests to the Claude API are issued by the Go SDK, and others are left to the program. Pagination and create retries show both arrangements.

*The SDK fetches the next page.* A paginated list endpoint splits its results across pages. A `.ListAutoPaging()` method hides the boundaries and requests more pages as the loop needs them. `iter.Next()` advances, `iter.Current()` yields the item, and `iter.Err()` is checked afterward.

```go
iter := client.Messages.Batches.ListAutoPaging(ctx, anthropic.MessageBatchListParams{
	Limit: anthropic.Int(20),
})
for iter.Next() {
	fmt.Println(iter.Current().ID)
}
if err := iter.Err(); err != nil {
	panic(err.Error())
}
```

*The program fetches the next page.* A `.List()` method such as `client.Messages.Batches.List()` retrieves a single page, with its items in `page.Data`. Going further is an explicit step: run `page, err = page.GetNextPage()` inside a `for page != nil` loop and examine `err` once the loop is over.

*The SDK repeats a create call.* For some create methods, including `client.Beta.Agents.New()` in the `Beta` namespace, automatic retries happen in just two situations: the API answered 429 Too Many Requests, or the SDK could not connect and so sent nothing. The request was not processed in either one, which rules out a duplicate resource.

*The program decides whether to repeat a create call.* Every other error from those methods comes straight back, and a response header of `x-should-retry: true` does not change that. A server error, or a connection that dropped or timed out after the request went out, might have left the resource in place. Confirm whether it exists before making the call a second time.